Before Claude edits a Word document with the docx skill, it needs the API of the Document library (a Python library for OOXML manipulation) and the XML patterns used to edit document files directly. The skill, published as an example in Anthropic's article on how to create Skills, therefore requires a complete start-to-finish read with no range limits. For tracked-change review, known as redlining, "Document Library" and "Tracked Change Patterns" get particular attention. All of this material lives in one file of roughly 600 lines, `ooxml.md`.